**Is it over-prescriptive to dictate the shape of Claude's answer?**

*A coworker says naming exact formats and limits boxes the model in, so I just write "summarize this meeting." Is he right?*

Anthropic's advice points the other way. Current Claude models, including Claude 4.6 and later models and Claude Haiku 4.5, respond well to clear, direct, explicit instructions, and being specific about the output you want can help improve results. Name both the format and the constraints. A more specific version of your prompt could read:

```text
Summarize this meeting as three bullet points covering decisions made, followed by a table of action items with owner and due date. Keep the whole summary under 150 words.
```

Here the bullets and table define the output format, and the word limit is a constraint.